`hooks/hooks.json` is the file that holds the hooks of a Claude Code plugin. When a `.claude` setup is packaged as a plugin, hooks are the one piece that leaves `settings.json`: the `hooks` object is copied from there into `hooks/hooks.json`. Cleanup follows once the plugin works. The originals are deleted from `.claude` and the `hooks` object is taken out of `settings.json`. Each hook runs twice until that is done.